**I'm new to using Claude in Slack. Our admin just added a service for our channel. How can I tell whether it really went through?**

Start a new thread in that channel and send:

```
@Claude what can you access from this channel?
```

If the fix worked, Claude Tag (Claude in Slack) lists the new connection or service in its reply. Make sure the thread is new. Claude isn't told about a connection added after a session started, so an older thread won't list it even though the connection can be used there when you ask for the service by name.